# Questions and Answers: The Zoom Plugin's Android Service Patterns

**What does the Android service patterns file cover?**
It belongs to the Contact Center skill of the partner-built Zoom plugin in the GitHub repository anthropics/knowledge-work-plugins. Written in Kotlin, it presents four Zoom Contact Center patterns, which are chat, video, scheduled callback and cleanup.

**Which callbacks does the chat listener override?**
The chat pattern passes a `ZoomCCChatListener` to `service.addListener(...)`, and that listener overrides six callbacks:

```kotlin
override fun unreadMsgCountChanged(count: Int) {}
override fun onClientEvent(event: ClientEvent) {}
override fun onEngagementEnd(engagementId: String) {}
override fun onEngagementStart(engagementId: String) {}
override fun onLoginStatus(status: IMStatus?) {}
override fun onError(error: Int, detail: Long, description: String) {}
```

Only the `status` parameter of `onLoginStatus` is nullable. Only `onError` takes more than one parameter.

**How is the video service configured before its UI appears?**
The video pattern calls three setters ahead of `service.fetchUI()`. One selects the default preview option, and the other two are given `false`:

```kotlin
service.setVideoPreviewOption(VideoPreviewOption.ZmCCVideoPreviewOptionDefault)
service.setAutoJoinWhenVideoCreated(false)
service.setUseBackwardFacingCameraByDefault(false)
```

**Does the scheduled callback pattern add a listener or log in?**
It does neither. The example gets its service from `ZoomCCInterface.getZoomCCScheduledCallbackService()` and initializes it with a `ZoomCCItem`, the value that describes the service being started. For scheduled callback that value is `ZoomCCItem(apiKey = callbackApiKey, sdkType = ZoomCCIInterfaceType.SCHEDULED_CALLBACK, serverType = CCServerType.CCServerWWW)`. The next and final call is `service.fetchUI()`.

**Which patterns include a listener at all?**
Chat and video do. Chat uses the six-callback `ZoomCCChatListener` shown above, while video adds `object : ZoomCCVideoListener {}` with no overrides after its three setters.